**Working directory and environment variables between calls**

The working directory and environment variables are shared state in a Claude Managed Agents cloud environment with async tools (beta). Values that one call sets can still be there for the next call, including a call from a different script of the same thread. They aren't dependable, though. The shell can restart at any time, so a call shouldn't rely on what an earlier call left behind.